**Am I right that /explore-data will notice holes in a time series, rather than only reporting the first and last date?**

You are. The /explore-data skill in the data plugin of anthropics/knowledge-work-plugins includes gaps in the time series among its checks for date and timestamp columns. The full list is:

```
min date, max date
null dates
future dates (if unexpected)
distribution by month/week
gaps in time series
```

Alongside the earliest and latest dates, the profile therefore covers null dates, how the data is distributed by month or week, and the gaps you asked about. Future dates are covered on the condition that they are unexpected.